Inside an editor plugin for mobile developers, a coding agent on Claude Opus 5.6 launches the linter and the full device test suite together. The linter is done almost immediately. The user then types, "Which branch are we on?" and watches a spinner for ten minutes.

Ordinary tool results explain both delays. Claude can't reply or take up other work until the tests finish, and it receives no results until the slow tool returns, not even the linter's, which was called at the same time.

Async tools on the Claude Messages API are built for this case. The plugin answers the test call right away with a `tool_result` block that has `status: "running"`, and Claude keeps working. During the run, Claude can call other tools and answer the branch question. The plugin sends the test outcome in another `tool_result` block once the suite ends.